Anthropic's Claude product overview page, at claude.com/product/overview, carries a heading that reads "Give Claude more." The line beneath it is "Hand Claude a task, not just a question," followed by "Tackle routines, tangled ideas, and big projects." With this wording Anthropic asks users to delegate a piece of work to Claude instead of only asking it for an answer, and it names three kinds of work to delegate: routines, ideas that are tangled, and large projects.